To fill a table of daily tokens per model and processing location, a translation bureau's script loops over every combination and fires a separate request for each. The developer wants one call instead.

The `group_by[]` query parameter on `/v1/organizations/usage_report/messages`, the usage endpoint of the legacy Usage and Cost API, does the splitting. Sending `group_by[]=model&bucket_width=1d` yields daily usage by model. Repeating the parameter groups by several dimensions together, here adding `inference_geo`, the data residency dimension:

```bash
curl "https://api.anthropic.com/v1/organizations/usage_report/messages?\
starting_at=2026-02-01T00:00:00Z&\
ending_at=2026-02-08T00:00:00Z&\
group_by[]=inference_geo&\
group_by[]=model&\
bucket_width=1d" \
  -H "anthropic-version: 2026-10-21" \
  -H "x-api-key: $ANTHROPIC_ADMIN_KEY"
```

This works for Claude Console organizations holding Admin API credentials. The Usage and Cost Analytics API, in beta, is the one to pick for new integrations.